**`allowed_callers` and `strict`**

`allowed_callers` and `strict` are two optional fields on a custom tool (`BetaTool`) in the Claude beta Messages API. `allowed_callers` is an array whose accepted values are `"direct"`, `"code_execution_20250825"`, `"code_execution_20260120"` and `"code_execution_20260521"`. `strict` is a boolean that, when true, guarantees schema validation on tool names and inputs.

```json
{
  "name": "lookup_order",
  "input_schema": {"type": "object"},
  "allowed_callers": ["direct", "code_execution_20260120"],
  "strict": true
}
```